# Code review: polling a Message Batch on Claude Platform on AWS

A teammate submitted a shell script that checks a Message Batch once a minute, ten times, through Claude Platform on AWS.

```bash
for i in $(seq 1 10); do
  curl https://aws-external-anthropic.$AWS_REGION.api.aws/v1/messages/batches/$MESSAGE_BATCH_ID \
      -H 'anthropic-version: 2026-10-21' \
      --aws-sigv4 "aws:amz:$AWS_REGION:aws-external-anthropic" \
      --user "$AWS_ACCESS_KEY_ID:$AWS_SECRET_ACCESS_KEY" \
      -H "x-amz-security-token: $AWS_SESSION_TOKEN" \
      -H "anthropic-workspace-id: $ANTHROPIC_AWS_WORKSPACE_ID"
  sleep 60
done
```

**Authentication: approved.** The call has the right shape for this platform. It signs with AWS SigV4 through `--aws-sigv4`, passes the access key ID and secret with `--user`, sends the session token in `x-amz-security-token`, and names the workspace in `anthropic-workspace-id`.

**Repeated calls: approved.** Retrieve a Message Batch is idempotent, so sending the request again is safe, and polling for completion is a supported use of it. The 60-second interval is the author's own choice.

**Output handling: change requested.** The script prints each response and never inspects it. It should read `processing_status`, which is `"in_progress"` in the endpoint's example response, and log the `request_counts` object, whose example keys are `processing`, `succeeded`, `errored`, `canceled` and `expired`.

**Errors: change requested.** The loop carries on whatever comes back. The endpoint can answer with HTTP status 400 and the code `organization_on_hold` or `claude_code_key_creator_not_member`, which appears at `error.details.error_code` in the body. General HTTP errors, which any method can return, are possible too. The script should report the status and the code when a request fails.